**Our handler attaches a fresh screenshot to every browser result. Is that fine for `switch_tab` too?**

It isn't. In the Claude API's browser use tool (`browser_toolset_20260801`), four member tools follow a stricter rule: `new_tab`, `switch_tab`, `close_tab`, and `list_tabs`. When one of them succeeds, the `tool_result` content is a single `browser_state` block, the structured tab inventory your application reports, with no image and no text beside it. The API composes the sentence Claude reads from that block, so your handler has nothing to add.

Failures flip the shape. Put an ordinary error message in `content`, set `is_error: true`, and leave the `browser_state` block out entirely. Give these four members their own code path so the screenshot step never runs for them.